To fetch the list of agents from the Claude API and watch the HTTP traffic at the same time, combine the listing command of the `ant` CLI with its tracing flag. Agents are in beta, so the resource name carries the `beta:` prefix. The request and the response are printed on stderr, and the API key is redacted there. The complete command line is this one:

```bash
ant --debug beta:agents list
```